Answering the only call left waiting on you normally lets its script continue, but a failed restart changes the outcome in Claude Managed Agents (beta) with async tools. If the server hits an `exhausted` error from outside a model request while starting the thread again, the thread goes idle with its scripts still open. They don't last: the next time the thread runs, the server ends every one. An `exhausted` error is a `session.error` event with that `retry_status` type, and the idle event in this case reports `retries_exhausted`.